An orchard's irrigation advisor uses Claude and a soil-moisture lookup. Its test logs glue the lookup, the reading and the advice into one string, so a bad recommendation is hard to trace.

The `/claude-api build-eval` layout stores each case's conversation in `traces/<id>_rep<k>.json` as a JSON list of turns. Every turn has `content` and a `role`: `system`, `user`, `assistant`, `tool_call` or `tool_result`. The fields `thinking`, `name` and `attachments` are optional.

```json
[
  {"role": "user", "content": "Water block C today?"},
  {"role": "tool_call", "name": "get_moisture",
   "content": "{\n  \"block\": \"C\"\n}",
   "thinking": "Need the latest reading."},
  {"role": "tool_result", "content": "{\"percent\": 31}"},
  {"role": "assistant", "content": "Block C can wait a day."}
]
```

Each tool call is its own entry with pretty-printed arguments as `content`, and its result is a separate entry. Extended thinking sits on the assistant or `tool_call` turn it preceded.